Server-side fallback is one of three ways to retry a request on another model after Claude Fable 5.2 refuses it. The other two are the SDK middleware and retry logic that you write yourself. A refused request is one that returns `stop_reason: "refusal"`. Server-side fallback is in beta, on the Claude API and on Claude Models on Google Cloud (Anthropic managed).